**Channels and DMs: what each is for in Claude Tag**

Slack channels are where Claude Tag handles shared work, acting with its own service accounts and the access an admin applied to the channel. One-to-one direct messages (DMs) suit personal tasks, because the session runs on your own claude.ai account with your connectors. A DM is also the choice for data you'd rather access under your own authenticated identity than under a shared channel credential.